Bitrise MCP is a plugin listed in the Claude marketplace on claude.com. Its job is to set up and manage mobile CI/CD (continuous integration and continuous delivery) on Bitrise. With it, a user can build, test, and distribute apps from an AI assistant. The listing names four kinds of app that it covers: iOS, Android, Flutter, and React Native.